**Kind of nervous about this. If I link my Shop Pay wallet, could Claude Duet just go buy stuff on its own while I'm not looking?**

No. Claude Duet is designed to ask before each purchase it makes with Shop Pay, Shopify's wallet. Approval happens purchase by purchase: when you ask for something, Claude Duet finds the item and asks you to approve it. You click "Review in Shop Pay" and approve the purchase there, and then Claude Duet pays.

This applies in Claude Duet, the research preview for Pro and Max plans in the US, which is the only place Shop Pay is available for now.